The inventory-planner skill in Anthropic's Small Business plugin tells Claude to cap an order at the days left in the season when the owner names an end date for it. It uses three formulas, where `sizing_velocity` is the daily sales rate used to size the order:

```
days_left       = season_end_date − expected_arrival_date
target_uncapped = (60 + lead_time_days) × sizing_velocity
target_capped   = days_left × sizing_velocity
```

The cap is never applied silently. Claude is to show both numbers and say which one is being ordered.